Six areas of Quora advertising each have their own skill: account audits (`quora-ads-account-review`), bids and pacing (`quora-ads-bidding-pacing`), campaign planning (`quora-ads-campaign-plan`), targeting choices (`quora-ads-contextual-targeting`), conversion measurement (`quora-ads-conversion-measurement`) and ad concepts (`quora-ads-creative-brief`). Together these make up what is included in a Claude marketplace plugin from Automations.app, listed as Quora Ads Optimizer - Automations.app.